A long string in the loop's state file puzzles a developer tuning a Claude-based podcast ad-copy writer. She has just changed her grading script and wonders whether to paste in a fresh value herself. In the `/claude-api hillclimb` workflow, which iterates on an app against a fixed eval, that field of `_state.json` is `harness_sha`, and it is never edited by hand. Only the eval runner writes it, and it does so on `--approve-harness`.

The harness is the eval's own code, such as the script that runs the cases and the script that grades them. Those files are named in `harness_paths`:

```json
"harness_paths": ["eval/run-eval.mjs", "eval/grade.mjs"]
```

She lists her scripts there, leaves `harness_sha` untouched in her editor, and lets the runner set it through `--approve-harness`.